**Claude Opus 5.5 and Claude Sonnet 5.5 as switch targets**

Claude Opus 5.5 and Claude Sonnet 5.5 each accept replayed `thinking` blocks from their own set of models, and a mid-conversation move from a listed model keeps the reasoning.

- Onto Claude Opus 5.5: from Claude Opus 5, earlier Opus, Sonnet and Haiku models, Claude Sonnet 5.5, or Claude Haiku 5.5.
- Onto Claude Sonnet 5.5: from Claude Sonnet 5, Claude Opus 4.8, Claude Haiku 4.5, earlier models, or Claude Haiku 5.5.

These switches behave identically on every platform that offers both models, Amazon Bedrock and Microsoft Foundry included.